The owner of a small job shop is sure a weld is unacceptable, but after searching the drawing and the purchase order he cannot find any line that says so. He considers writing down a limit that seems typical. The NCR contract in Anthropic's claude-for-manufacturing plugin forbids this in a nonconformance report (NCR): "Never invent a requirement." When the requirement genuinely cannot be located, the report sets the flag, leaves the citation null and is flagged as blocking:

```yaml
requirement_cited: null
requirement_not_locatable: true
```

The contract calls that a complete and honest outcome, and says an asserted requirement is not. The owner's report goes out marked as blocking, and the `root-cause-capa` skill, which consumes NCRs, blocks while the cited requirement is missing.